Kwame, a freelance developer, is writing a tool that both changes Zoom webinars and displays them in a list. He plans to request only the permission for making changes, since its description begins with the word "View".

The associated API lists deserve a closer look. According to the classic OAuth scopes reference in the partner-built Zoom plugin, kept in Anthropic's knowledge-work-plugins repository, `webinar:write` is described as "View and manage your webinars" and `webinar:write:admin` as "View and manage all user Webinars". These scopes, which are named permissions for an app, list the same 30 associated APIs, and none of the 30 is a Get or List API.

Calls such as Create a webinar and Update a webinar appear under the write scopes. List webinars and Get a webinar appear under `webinar:read` and `webinar:read:admin`, so those are the scopes that match the display side of Kwame's tool.